At a drone-survey firm, each new client project gets a fresh Anthropic workspace, and the operations lead wants an unattended job to create them with Terraform instead of asking an admin every time.

Workspaces are organization resources. On the Claude API, a Workload Identity Federation profile can manage those through the Anthropic Terraform provider, within federation's documented permissions and constraints, when two conditions hold. The profile's federation rule grants the `org:admin` scope, and the service account that the rule targets has `organization_role` set to `admin`. An account left at the default role, `developer`, falls short.

The `org:admin` rule itself is created in the Claude Console. The firm should also avoid leaving a long-lived organization admin credential on a shared runner, where provisioners, external data sources, and other providers can read it.